**Finding where a Claude Tag channel's model and reply mode are set**

A Claude Tag Slack channel's `model` or `reply_mode` value can come from any of six settings levels: `slack_workspace`, `slack_parent_channel`, `slack_grid_channel`, `slack_default`, `slack_channel` or `default`. To learn which level supplied the value shown in `settings`, a configuration using the Anthropic Terraform provider (public beta) reads the `anthropic_beta_claude_tag_slack_channel` data source. The answer is in two read-only attributes, `sources.model` and `sources.reply_mode`, each of which has one nested attribute per level.

```hcl
data "anthropic_beta_claude_tag_slack_channel" "team" {
  id                = "slch_..."
  include_inherited = true
}

output "reply_mode_source" {
  value = data.anthropic_beta_claude_tag_slack_channel.team.sources.reply_mode
}
```